**Worked example: one teacher's AI value document**

Claude Academy's course AI Fluency for K-12 Educators asks each educator to write a personal AI value document. It is short and honest, and it has three sections: Intentions, Principles, and Boundaries. It must also capture the 2–3 rules the educator wants to hold themselves to and the one kind of work they will always do themselves. The illustration below comes from an imagined middle school English teacher, and another educator's content would differ.

```text
Intentions
I use AI to brainstorm lesson ideas and draft practice materials.

Principles
1. I read everything AI drafts before students see it.
2. I choose the learning goal before I ask AI for help.

Boundaries
I always write the final comments on student essays myself.

This year's step
Debrief my AI use with colleagues.
```

The two numbered rules and the boundary say plainly what this teacher will and won't do with AI. The course recommends that clarity because values that have been stated help an educator hold their non-negotiables.

The second rule reflects a key takeaway of the course, "AI is not the pedagogy—you are." The teacher sets the goal, and those values keep the teacher in the driver's seat.

The final line is the teacher's one commitment for staying thoughtful as AI evolves. Debriefing with colleagues is among the course's example steps. The others are following trusted researchers or educator voices, revisiting district guidance each semester, and testing new tools only in low-risk contexts first.